The breakdown-diagnosis skill is part of Claude for Manufacturing, an Anthropic plugin kept in the GitHub repository anthropics/claude-plugins-official. It works from five kinds of evidence, which its reference file `evidence-sources.md` ranks by value: first free-text close-out notes, then the sensor window, maintenance history, photos, and finally the manufacturer's manual. The file remarks that this is not the order anyone expects. It also explains why the skill exists: a technician at a stopped machine has every one of the five available and no time to assemble any of them, and in the file's words, "That gap is the skill."